**Switching approval behavior in Claude Code**

Suppose you want Claude Code to move to a different baseline for approvals, for instance to have Claude present a plan before it starts working. That means changing the permission mode, and the control depends on where you work. People using claude.ai, the Desktop app, or VS Code use the mode selector. At the command line, the way to cycle between modes is pressing `Shift+Tab`.